A consultancy plans a weekend migration: read its whole plugin inventory, upload dozens of new versions, and check several Git repositories before connecting them. The developer needs to know how fast each part of the script may run.

The Plugins API for Claude Enterprise organizations sets three limits per organization:

| Requests | Limit per minute |
| --- | --- |
| Reads: every `GET` endpoint and marketplace validation | 300 |
| Writes | 60 |
| Marketplace validation, across both validation endpoints | 10 |

Writes are creating a plugin or version, changing the served version (the one members get), deleting, setting or removing an installation setting, and updating a marketplace.

Marketplace validation, which checks marketplace content before it is connected, counts as a read and also against its own limit of 10. Both limits are checked before the request body is read. The script should pace uploads under 60 per minute and repository checks under 10.